**Q: Our nonprofit's AI policy for Claude is signed. One all-staff email and I'm done?**

One email isn't enough. Claude Academy's nonprofit tutorial advises repetition: send a note the day invitations go out, repeat it at the next all-staff meeting, have managers raise it with their teams, and pin the policy where staff already look.

The note should link the policy, tell staff to use the organization's Claude account rather than personal AI tools for work, include your "you said, we decided" paragraph (how staff input shaped the policy), and name the policy owner and support route. It can also suggest asking Claude "can I use Claude for this?", but cut that line if the Claude for Nonprofits plugin isn't on for your organization.